**Q: How many schema hits does the Cookbook's text-to-SQL example hand to Claude, and in what format?**

Up to 10 columns with a similarity of at least 0.3, one per line. The Claude Cookbook's Text to SQL guide (Python, September 23, 2024) does this Retrieval Augmented Generation (RAG) step in `generate_prompt_with_rag`:

```python
def generate_prompt_with_rag(query):
    relevant_schema = vectordb.search(query, k=10, similarity_threshold=0.3)
    schema_info = "\n".join(
        [
            f"Table: {item['metadata']['table']}, Column: {item['metadata']['column']}, Type: {item['metadata']['type']}"
            for item in relevant_schema
        ]
    )
    return generate_prompt_with_cot(schema_info, query)
```

`vectordb` is the guide's vector store of embedded column descriptions. `generate_prompt_with_cot` is its builder for a chain-of-thought prompt, which asks Claude to reason before writing SQL. It receives the retrieved lines in place of the full schema.